**Q: Company facts in a Claude support prompt: paste them in raw, or mark them somehow?**

Anthropic's Acme Insurance support chatbot example, written in Python for the Claude API, marks them with XML tags. Every block of fixed company or product information opens with `<static_context>` and closes with `</static_context>`, and the tags sit inside the Python string itself. An abbreviated block:

```python
STATIC_CAR_INSURANCE = """
<static_context>
Car Insurance Coverage:
Acme's car insurance policies typically cover:
1. Liability coverage: Pays for bodily injury and property damage you cause to others.
...
</static_context>
"""
```

The general company overview and the electric car insurance description use that same tag name. Each block gets its own opening and closing pair, so the combined prompt contains three `<static_context>` sections.